**Can someone show me a full skill and what triggers it?**

Claude Academy uses this made-up example. A skill is a folder of written instructions, and typing "Plan my day." makes the AI open `day-planner/SKILL.md` and follow it:

```markdown
---
name: day-planner
description: Use this when I ask you to plan my day.
---

# Day planner

## Steps

- Check my email for anything I need to do.
- Check my calendar for anything I need to do.
- Make one plan for the day, with a time for each thing.

## Keep in mind

- Put anything due today first.
- Say where each thing came from: email or calendar.
- Keep noon to 1:00 free for lunch.
- Don't reply to any email or change my calendar. Only make the plan.
```

"Steps" lists the work, and "Keep in mind" lists the rules.